IT, security and procurement are the three groups that receive information at the very start of an organization's move to unified Claude, which puts chat and Cowork in one experience. What gets forwarded to them is what changes for the organization's members, once the person leading the move has looked at it. Claude Academy names this opening stage, number one of four, "Understand the change."